**What am I supposed to return from a `settings.read` hook in a Claude Code mod?**

There are three options. To leave the settings as they are, return the result of `next(e)` unchanged; `next` is the following handler in the chain. To change the settings, return `{ value }` with the settings object you want. To refuse the request, return `{ deny: reason }`.

The effects depend on the reader. With `{ deny: reason }`, a mod's `$.settings.read` call rejects, while Claude Code (v2.1.304 or later, where the hook runs on its reads) keeps the settings as they were merged before any hook answered. With `{ value }` on a Claude Code read, a key you omit is unset, so build your object from the `value` that `next(e)` gives you.